The Kuliko AI plugin for Claude, which connects a user's Kuliko study library, includes six tools for subjects and documents. Two concern subjects and four concern documents:

```
create_subject
list_subjects
create_text_document
get_document
get_document_text
list_documents
```

Going by their names, the tools cover creating and listing subjects, creating a text document, getting a document or its text, and listing documents.